**Recording's sitting in Dropbox. Can Claude transcribe it via Speko and show when each word was said?**

Yes. Once the Speko plugin from the Claude marketplace is connected, you paste a link to the recording and ask for a transcript with word timestamps, which mark the time of each word in the audio. Speko's listing shows the request as "Transcribe this Dropbox recording with word timestamps". Drive works the same way in its examples: another suggested prompt is "Transcribe this Drive recording and give me word timestamps."